**`session.status_idle` right after a budget update**

`session.status_idle` can be the only response to raising or removing the budget of a Claude Managed Agents session (beta) that reports `budget_reached`. It arrives, this time without `budget_reached`, when nothing paused at the budget is still waiting: no dynamic workflow run, no thread, and no unread ending notice (the message telling the agent that a run ended). In that case the update starts nothing. An ending notice that your interrupt is holding doesn't count as waiting for this purpose.